Marta, a freelance developer, is entering her server's address into a Zoom app's settings and needs to know what Zoom will send to check that address. While a webhook URL is being configured, Zoom sends a validation challenge, an event named `endpoint.url_validation`. The Zoom plugin's RTMS webhooks reference, in Anthropic's knowledge-work-plugins repository, shows how to answer it. The handler takes `payload.plainToken`, computes an HMAC-SHA256 digest keyed with the secret token, encodes it as hex, and returns both values as JSON:

```javascript
const { event, payload } = req.body;

if (event === 'endpoint.url_validation') {
  const hash = crypto
    .createHmac('sha256', process.env.ZOOM_SECRET_TOKEN)
    .update(payload.plainToken)
    .digest('hex');

  return res.json({
    plainToken: payload.plainToken,
    encryptedToken: hash
  });
}
```

In this example the secret comes from the `ZOOM_SECRET_TOKEN` environment variable. Other events get a plain 200 response.